# Decision guide: pass through, replace, or deny in a Claude Code `settings.read` hook

A Claude Code mod's `settings.read` hook intercepts settings reads, and its return value has different consequences depending on who asked. Identify the reader first with `next.origin`, a property of the hook's `next` argument. Claude Code appears as `{ plugin: 'engine', tier: 'core' }`, while a mod appears with its own name in `plugin`. Hooks see Claude Code's reads on v2.1.304 or later.

**You only want to observe.** Return what `next(e)` resolved to, unmodified. The settings remain as they are.

**You want a mod to receive different settings.** Return `{ value }`. That mod's `$.settings.read` call resolves to your `value`. If it asked for a particular `key`, it gets that key taken out of your `value`, which is why `value` should be a whole object and not an array.

**You want to keep a mod from reading settings.** Return `{ deny: reason }`. The call rejects with a message in the form `<calling mod>: $.settings.read: <reason>`. This hook refuses one mod, named `other-mod` here:

```javascript
on('settings.read', async ($, e, next) => {
  if (next.origin.plugin === 'other-mod') return { deny: 'Not available to this mod' }
  return next(e)
})
```

The resulting message is `other-mod: $.settings.read: Not available to this mod`.

**You are considering a denial of Claude Code's own read.** A `{ deny: reason }` here doesn't leave the session without settings. It keeps them as they were merged before any hook answered, and your `reason` is written to the debug log.

All of this assumes the hook runs: the built-in guard can skip it, on a Team or Enterprise login or a managed machine, in a mod you install or load with `--plugin-dir`.